A saving of about half came with a shakier pass rate when one Claude API workload gave up its live tool calls. Its inputs were fetched ahead of time, the whole task was packed into one single-shot request, and that request went through batch processing. Compared with the interactive configuration, the bill was roughly half as large, while the pass rate did not hold as firmly. That trade was recorded in the Anthropic cookbook's worked example of flattening a tool loop for batching.